**Hearing about a cap before people are stopped by it**

Gwen manages the software budget at a regional newspaper group. She checks the company's Claude Enterprise spending every morning out of fear that the whole newsroom will be cut off on deadline day.

Spend-threshold alerts cover that worry. Claude Enterprise notifies admins when spending reaches 75% and again at 90% of an org-level spend limit, which gives her time to raise the cap before anyone is blocked mid-task.

The sports desk shares a pooled group budget, meaning its members draw from one common pool. That pool has a separate alert schedule: billing admins are notified at 50%, 75%, 95%, and 100% of the pool. Gwen therefore watches two sets of notices, the 75% and 90% warnings for the organization-wide limit and the four pool warnings that go to billing admins.